# Design note: where calls originate and whose credentials they use

A Claude Code self-hosted environment (public beta on Team and Enterprise plans) runs cloud sessions on runners that you operate. Two behaviors shape a deployment design: connector calls and the push on release.

## Connector calls come from Anthropic

The claude.ai connectors, for example Slack, Linear, and GitHub, are invoked from Anthropic's infrastructure. Your runner doesn't make those calls. Connector traffic in a self-hosted session passes through `api.anthropic.com` instead of starting inside your network boundary. A design that needs tool traffic to remain inside the network replaces the connectors with equivalent tools running as local MCP servers on the runner image.

## The release push comes from the runner host

The runner flag `--push-outcome-on-release` preserves committed work across a resume. Before releasing a session, the runner makes a best-effort push of the session's outcome branches, and the resumed session begins from those commits. Three design consequences follow.

1. **Credentials.** The push authenticates with the runner host's own git credentials. That holds even on a runner that uses Anthropic-managed git.
2. **Coverage.** Every runner in the environment needs the flag. A runner that lacks it resumes the session from its starting branch.
3. **Trust.** On resume, the runner fetches the previously pushed branch and does not verify who pushed it. Restrict who can push to `claude/*` refs on the source remote before turning the flag on.

Deployments behind a self-hosted Agent Proxy should review the Git and GitHub limits that apply there before setting the flag.